**Ordering text and a finished async call's output on a message thread**

Sometimes the next turn has two things to carry: text for Claude and the output of an async tool call that has finished since an earlier turn. If the conversation runs on a message thread in the Claude Messages API (beta `message-threads-2026-08-12`), the output leads and the text follows it. The output also belongs in the opening entry of the continue request's `messages`, not a later one. Async tools name this output a late result, and the rule is to put it first.